**Q: Would escalating to an owner or admin get Claude Code on the web and Claude in Slack running? Our Claude Enterprise org has CMEK, and I filed tickets for both.**

Escalating won't fix either ticket. In a Claude Enterprise organization that uses customer-managed encryption keys (CMEK), both products are off, and enabling them doesn't change the outcome. If an owner turns on Claude Code on the web, members still can't start new sessions. If an admin turns on Claude in Slack, Claude still declines requests there.

For coding work, Claude Code on the CLI is encrypted with your organization's key, message content included. An owner can also turn on Claude Code Desktop, which is off by default, for local sessions.